When a Claude API cost report shows a ceiling as a relative bucket even though spend data was available, a failed fetch may be the reason. Sizing a lever combines the workload's measured or estimated spend components with published per-model figures, and those figures have to come from a copy retrieved at the start of the analysis. If retrieval did not succeed, the bucket replaces the number. The page to retrieve is Anthropic's Cost Optimization page.